**Failing Claude Code requests caused by a retired model**

Failed requests, background tasks among them, are what Claude Code users get when they call a model that has been retired on Microsoft Foundry, Claude Platform on AWS, Google Cloud's Agent Platform and Claude Models on Google Cloud (Anthropic managed). The fix applies to every Claude Code version: look through settings such as the `availableModels` allowlist, the `--model` flag, `ANTHROPIC_MODEL` and `ANTHROPIC_DEFAULT_SONNET_MODEL`, and swap out each mention. The model to replace is Sonnet 4.5.